# Design note: which processes count against Claude Code's memory cap

On Linux and WSL, `CLAUDE_CODE_TOOL_MEMORY_LIMIT` (Claude Code v2.1.233 or later) takes a size such as `4G` and keeps one runaway build from starving the session. The budget is pooled: a session's Bash, PowerShell, and Monitor tool commands draw on it together, and the kernel kills a command when the total can't fit. Monitor commands ran outside the cap before v2.1.246.

Claude Code starts other processes as well, and `CLAUDE_CODE_TOOL_MEMORY_CGROUP_EXCLUDE` (v2.1.246 or later) decides which of them join the pool. It is a comma-separated exclusion list, so any kind you leave off is capped.

| Value | Meaning |
| :- | :- |
| `mcp` | Exempt local MCP servers |
| `lsp` | Exempt language servers |
| `hooks` | Exempt hook commands |
| `plugin` | Exempt commands that plugins run |
| `helper` | Exempt Claude Code's own helper commands, such as `git` |
| `agent` | Exempt child Claude Code processes, such as agent teammates |
| `none` | Cap every kind |
| `all-new` | Cap only Bash, PowerShell, and Monitor commands |

A name that Claude Code doesn't recognize is ignored, so a misspelled kind earns no exemption.

Leaving the variable unset hands the choice to configuration that Anthropic delivers from the server. That set of capped kinds can change over time, so set the variable yourself when the set has to stay fixed.

One exemption holds whatever you list. A permission-gating hook, meaning one that can block an action or change its outcome, is kept out of the cap, and so is any MCP server that such a hook calls. This way the kernel killing the hook can't allow the action it was blocking.